# A conversation about spend limits and cost data in the Anthropic SDKs

Two engineers were pairing on a finance dashboard. Tomás had noticed `.spend_limits` under `client.beta.organization`, where Anthropic's SDKs expose the Admin API for organization management.

"We're a Console organization with an `sk-ant-admin` key," he said. "Can we just call it?"

Only if the organization was in the preview, Mei answered. In current SDK releases, `.spend_limits` belongs to a set of endpoints for Claude Enterprise organizations, together with the Claude Enterprise Analytics API (`.analytics`) and RBAC groups and roles (`.rbac_groups`, `.rbac_roles`). An early-access preview opens the spend limit part to some Console organizations, which can then use their admin credential to set, read, list and delete limits on the organization and on its workspaces.

Tomás asked how their sister company, a Claude Enterprise customer, would authenticate.

"Differently," Mei said. "For those endpoints, an `sk-ant-admin` key isn't what they use. Their primary owner goes to claude.ai and creates a scoped key carrying the scopes that match the calls. If the dashboard shows custom roles, the scope for that read is `read:members`."

"So if we're not in the preview, the cost chart is out too? It's under `.analytics`."

Mei pointed out that the accessor was misleading him. `.analytics.usage` and `.analytics.cost` make up the Usage and Cost Analytics API, which is distinct from the Claude Enterprise Analytics API despite the shared name. It serves Console organizations and Claude Enterprise organizations alike.

They settled on a plan: build the usage and cost charts on `.analytics.usage` and `.analytics.cost` for both companies, enable the spend limit panel for the Enterprise company with its scoped key, and leave that panel off for the Console organization until someone confirmed that it had early access.